To cut alert noise, a developer on a job-posting writer proposes deleting the error-code alarms on Claude calls, since Anthropic already pushes a notification and an email when the company's encryption key is refused.

Those alarms should stay. The `external_key.failed` and `external_key.recovered` events of organization webhooks (beta, Claude API) aren't meant to be the only signal for a customer-managed encryption key (CMEK). If keys at several organizations start to fail at about the same time, both events and the emails might be missed, because the cause might be Anthropic or a cloud provider.

Monitoring needs two more pieces beside the webhook endpoint. The first is an alert on three Messages API errors: `cmek_key_disabled`, `cmek_key_network_blocked` and `cmek_key_unreachable`. The second is a job that catches up on missed events at a regular interval.